**Q: How many eval runs does a "staircase walk" over Claude models and effort levels save, and where does it start?**

It starts at the top-left corner of a grid whose rows are Claude model tiers ordered by capability and whose columns are effort notches from low to high. That corner is the top tier at low effort. From there the walk is monotone and traces the boundary of the cells that clear your pre-registered quality floor. It visits roughly (tiers + effort notches) cells, where a full grid needs (tiers × effort notches). With four tiers and four notches, for example, that is about 8 cells against 16. The cells it skips are the expensive corner.